**What is `organization_id` doing in the `anthropic` provider block?** *My login already belongs to an organization, so the argument looks redundant to me.*

It acts as a guard. In the Anthropic Terraform provider (in beta), `organization_id` ties the configuration to a single organization:

```hcl
variable "organization_id" {
  type = string
}

provider "anthropic" {
  organization_id = var.organization_id
}
```

Each time Terraform plans, the provider checks that the credentials in use belong to the organization you named. When they belong to another one, it refuses to proceed. That check matters because the active credentials aren't always the ones you expect. An exported `ANTHROPIC_API_KEY`, for instance, overrides a login made with `ant auth login`. With the pin set, a key from a different organization stops the plan.